**Q: We have an older integration that requests `patient/Patient.write`. I've been assuming the old SMART "write" permission means everything, reads included. Is that so?**

No. That scope is written in SMART v1, the legacy SMART on FHIR syntax that is still widely used, whose form is `<context>/<resource>.<read|write|*>`. According to the `smart-auth.md` reference in the `fhir-developer` skill of Anthropic's Claude for Healthcare plugin, `.write` corresponds to the SMART v2 letters `.cud`: create, update and delete, with no read or search.

The other two v1 permissions map as follows. `.read` equals `.rs` (read and search), so `patient/Patient.read` is the same as `patient/Patient.rs`. `.*` equals `.cruds`, so `patient/Patient.*` is the v1 scope that covers all five actions on Patient.